**Surely the server encrypts files before writing them to the store?** *Experienced ops person, new to self-hosted Claude Managed Agents, writing our runbook.*

It doesn't. With the Files API (in preview on self-hosted servers), the contents of every file live in the file store, which is the bucket or directory you provide, and the server applies no encryption to them. Your runbook needs a second entry too: backing up the database doesn't capture those contents, so a restore from a database backup alone won't bring files back. Both jobs fall to you as the operator. Set up encryption for the store, and back it up separately from the database.